**My server log says `the file store failed its check`. What check is that?**

*I never ran a test myself. This is a self-hosted Claude Managed Agents server, and I just configured storage for the Files API.*

The server runs that test on its own. Every time a self-hosted Claude Managed Agents server starts, it tries to write an object to its file store (the bucket or directory that holds file contents for the Files API, which is in preview), read it back, and delete it. Your line means the store is broken. The `error` field on that same line states the cause, so read it first.

Once the store is ready, startup logs this line instead:

```text
the file store works: the server wrote, read and deleted an object
```